**Keeping the no-new-pods window short in a Helm MCP tunnel fix**

No new pod can start between the removal of the stored domain and a passing setup run. On a Helm install of a Claude Enterprise MCP tunnel with a setup-issued server certificate, the order of a domain or ID correction reflects this. The `helm upgrade` command is made ready first and left unrun, unless you use Argo CD, which doesn't need it. The stored domain is then removed and setup follows at once. Waiting for the rollout and restarting the pods complete the Helm steps. Research preview tunnels need at least release 3.0.0.